Setting only a location, with no project or workspace ID, is already sufficient to steer the `ant` CLI toward Claude Models on Google Cloud (Anthropic managed). The same holds for a project alone or a workspace ID alone. The CLI then obtains its credential from Google Application Default Credentials. These settings take priority over the active profile, while the Workload Identity Federation environment variables take priority over them. They are provided with the `ANTHROPIC_GOOGLE_CLOUD_*` variables or the `--google-cloud-*` flags.